**Briefing: access, ownership and tools of the Givebutter app for Claude**

*What Givebutter is.* According to its Claude marketplace listing, Givebutter is a fundraising and donor management platform that tens of thousands of nonprofits trust. The listed app connects a Givebutter account to Claude.

*Who is responsible for the app.* Givebutter built it, and Givebutter maintains it.

*How it authenticates.* The app uses OAuth, an authorization method, which the listing describes as handling authentication securely. Control of access stays with the user, who can end the connection at any time by disconnecting.

*What Claude can see.* The connected account sets the boundary. Existing Givebutter account permissions continue to apply, and Claude can access only the information visible to that account.

*Where answers come from.* Claude retrieves them directly from the organization's live data in Givebutter.

*Which tools it provides.* The listing names five tools, each beginning with the prefix `givebutter_`:

- `givebutter_help_center`
- `givebutter_load_entity_context`
- `givebutter_query`
- `givebutter_who_am_i`
- `givebutter_widget_helper`

An administrator reviewing the app therefore has these points to note: one maintainer (Givebutter), one authentication method (OAuth), one scope rule (the connected account's permissions) and five tools.